SEC filings, investor presentations and any public financial documents are the materials from which one Claude marketplace connector says it draws its fundamental data. Each data point, by the listing's account, is overlaid with a hyperlink that leads to the document it came from. The connector described this way is Daloopa, and its listing characterizes the fundamental data it supplies as high quality.